**One call from prompt to final answer, with memory in between**

A memory exchange with `claude-opus-5-6` can involve several rounds of requested file operations and returned results. A Python developer who cares only about the last message can let the SDK handle those rounds. Build a memory tool object, for example `memory = BetaLocalFilesystemMemoryTool(base_path="./memory")` from `anthropic.tools`, and supply it as `tools=[memory]` together with `model="claude-opus-5-6"`, `max_tokens=1024` and `messages`. The method that takes these arguments is `client.beta.messages.tool_runner`, in the SDK's beta namespace. Its `until_done()` method hands back the final message, and you read that message's `content`.